**Storage destinations** is the area of the Claude Console's Data retention page where you connect buckets, and each connected bucket is called a storage destination. Connecting comes first and assignment follows. For Enterprise Frontier Safeguards (EFS, in beta), you select a destination for a workspace under **Sealed Safety Data storage**, which is for encrypted prompts, responses, and model reasoning, or under **Safety Case and Transcript storage**, which is for items your team can read.